**Q: There's no Skills section in my Claude app, and my friend sees hers but they're greyed out. What are we missing?**

Check code execution in both cases. Skills require the code execution environment to function, so a missing Skills section or greyed-out skills can mean it's disabled. Where to fix it depends on the plan:

- **Free, Pro, Max, and Ultra:** enable code execution yourself in Settings > Capabilities.
- **Team and Enterprise:** it is set in Organization settings > Plugins & skills, in the "Policy" tab, and may be disabled at the organization level. Check with your organization's Owner.

Once it's on, go to Customize > Skills to access your skills.